In its second step, the `submit-solution` skill in anthropics/cwc-workshops tells Claude to show a StockPilot workshop attendee their changes with this command:

```bash
git diff main -- agent-decomposition/agents/starter/agent.py
```

Claude then walks through the diff briefly, covering which tools the attendee dropped, which skills they enabled and which subagent approach they wired. An empty diff means the attendee has not edited the starter agent, and in that case Claude is to ask whether they worked in a different file.